The MCP toolset of an agent in Claude Managed Agents (beta) is a tool entry that points at an MCP server the agent has declared. In the Anthropic Java SDK it is built with `BetaManagedAgentsMcpToolsetParams`, passed to `.addTool(...)`, and its `mcpServerName` repeats the name given to the server. This class and the server class, `BetaManagedAgentsUrlMcpServerParams`, are imported from the same package.

```java
import com.anthropic.models.beta.agents.BetaManagedAgentsMcpToolsetParams;
import com.anthropic.models.beta.agents.BetaManagedAgentsUrlMcpServerParams;

// on AgentCreateParams.builder(), for a server declared with .name("github")
.addTool(BetaManagedAgentsMcpToolsetParams.builder()
    .mcpServerName("github")
    .build())
```